**Q: MCP sampling priorities: is 1 high or low? And does `costPriority: 1` mean "spend freely"?**

A value of 1 is high, and it measures how much a factor matters. In `ModelPreferences`, the model-selection preferences a server sends with `sampling/createMessage` under Model Context Protocol (MCP) version 2026-07-28, each priority is a number where 0 means the factor is not important and 1 means it is the most important factor:

- `costPriority`: cost
- `speedPriority`: sampling speed (latency)
- `intelligencePriority`: intelligence and capabilities

So `costPriority: 1` says that cost is the most important factor when selecting a model, while `costPriority: 0` says that cost is not important. All three fields are optional and advisory, and the client MAY ignore them. `ModelPreferences` is deprecated as of protocol version 2026-07-28 (SEP-2577) but remains in the specification for at least twelve months.